**Q: We're letting agents modernize an old codebase. What test-related checks should every change pass before we call it correct?**

Anthropic's article "How to prepare for AI-driven code modernization projects" (Jonah Ezekiel and Lexie Tonelli, September 23, 2026) calls that set of checks the certificate: the conditions every modernization change must meet. Its contents depend on the target end state, but it usually draws from a list that includes four conditions about tests and benchmarks:

- The original test suite passes.
- Claude-authored tests written during the modernization all pass.
- Test coverage meets an agreed threshold.
- Performance benchmarks stay within an agreed bound.

Each condition should be checkable without a human in the loop, so the agentic workflow can iterate on a change until it passes or flag it for human review.